**Doesn't `defer_loading: true` hide a tool from Claude until I announce it?**

Not when the request also includes the tool search tool. Search is able to find a deferred tool and call it, so a definition declared early is reachable before its provider is ready. In a Claude API integration that uses tool search, leave the tool out of `tools` entirely until it works. On the turn it becomes available, append it with `defer_loading: true` and announce it with a `tool_addition` block in an appended `role: "system"` message (beta `mid-conversation-tool-changes-2026-07-01`). On models with preserved thinking, such as Claude Fable 5.2, this late deferred append keeps earlier `thinking` blocks valid.